A nightly reconciliation job at a law firm's IT department replays saved IDs for Claude's Slack configuration, and some that worked last month now come back as not found. The developer wants to know what could have changed.

The job uses the Claude Tag API (beta, Claude Enterprise organizations only), which manages Claude Tag in Slack. A valid Claude Tag Bundle ID, starting with `capp_`, returns `404` when the Bundle doesn't exist or belongs to another organization. A well-formed request gets this `404` even if it has other errors, so correcting the Bundle ID may reveal further problems.

A valid Bundle target ID, starting with `btgt_` and returned when a Bundle is attached, gives `404` in three cases: the target belongs to another Bundle, it was detached, or it names a channel or workspace that isn't set up in Claude Tag anymore.